The Models Overview page of the Claude Platform documentation covers all Claude models. It supplies four kinds of current information about them: model IDs, context windows, pricing and comparative latency. Its address is `https://platform.claude.com/docs/en/about-claude/models/overview.md`, and since that URL ends in `.md`, a fetch of it returns the page as Markdown.